Disk space is the open question for a developer at a sign-making shop. Claude will operate a desktop cutting-layout program, taking many screen captures and saving exported files, and he isn't sure whether those pile up on his server or in an Anthropic account.

He should plan for his own storage. The computer use tool, which gives Claude screenshots and mouse and keyboard control, is a client-side tool, meaning that his application runs each action. Screenshots and files are therefore captured and stored in his environment, not by Anthropic. Anthropic does process the screenshot images and action requests in real time as part of each API call, and retention for those requests follows the API and data retention terms. Because his application controls where and how the data is stored, the tool is eligible for zero data retention (ZDR), with restrictions that apply to Covered Models.